**Ship Your First Managed Agent: the stages**

"Ship Your First Managed Agent", a Code with Claude workshop in Anthropic's `anthropics/cwc-workshops` repository, builds the SRE (site reliability engineering) agent for its on-call dashboard in stages. It starts with one agent that has a runbook Skill and custom tools. Multiagent comes next: an incident commander with an investigator thread for each open on-call page. The remaining parts are memory stores, covering team history plus the agent's own notebook, and file output, a postmortem PDF that the participant downloads.